`clear_thinking_20251015` can be left out of a Claude API request, in which case Haiku, Fable and Mythos models apply their own defaults to earlier thinking. Haiku is split by version: Claude Haiku 4.5 and earlier keep thinking only for the turn in progress, and Claude Haiku 5.5 and later keep all prior thinking. Fable and Mythos have no such split, since all their models keep all prior thinking. The strategy belongs to context editing, which is in beta.